Dara is a freelance developer with a dozen client repositories. Some shell restrictions she wants everywhere, and others make sense only for one client's project. She has been retyping preferences at the start of each session and wants them saved in the right place.

Claude Code's Bash sandboxing, which limits where Claude's shell commands can write files and which hosts they can reach, takes its settings from settings files, and the file she picks sets the scope. She has two choices for sandbox settings:

- `~/.claude/settings.json` makes a setting apply across her projects.
- `.claude/settings.local.json` makes a setting apply to one project.

Her general preferences belong in the first file and the client-specific ones in the second. Claude Code can ignore entries in `.claude/settings.local.json` in some cases, such as when managed settings set `allowManagedDomainsOnly` to `true`.